**Ordering two tasks on the same sprint board**

A camping-gear rental site has two tickets this sprint: set up the organization's own encryption key, then write explanations for its security sign-offs in claude.ai. The developer intends to start the second ticket the minute she closes the first, expecting the new key to cover her text.

The gap between them matters. With customer-managed encryption keys (CMEK), the key might not take effect as soon as it is set up. On the Security posture page, an attestation records how the organization stands on a security control, and its comment is the written answer saved with it. A comment saved before the key takes effect stays under Anthropic's key, even when setup was already finished.

She should make the second ticket depend on the key having taken effect. The attestation's fields are not encrypted with the organization's key at any point.